`note-writer` is the Write-holder in the Earnings Reviewer managed-agent template from Anthropic's `anthropics/financial-services` repository, meaning it is the tier given the `Write` tool. Its full toolset is `Read`, `Write` and `Edit`. It has no connectors, and it does not touch untrusted documents, the category in which the template places earnings transcripts and press releases.